# The Get Per-User Cost report for Claude Enterprise

Organizations on a Claude Enterprise plan can ask which people account for the most Claude spending by calling the Get Per-User Cost endpoint:

```
GET /v1/organizations/analytics/user_cost_report
```

The response lists cost per user in USD over a date range, ranked by spend. Calling it takes an API key with the `read:analytics` scope.

**What "per user" covers.** The report counts only cost that is attributed to a user account. Some spending has no user account behind it, and that spending does not appear. Code Review usage is one example, and Claude Tag (Claude in Slack) usage in Slack channels is another. Adding up every row therefore gives the total of user-attributed cost, which can be smaller than the organization's full cost. The complete picture by product comes from a different call, `GET /v1/organizations/analytics/cost_report` with `group_by[]=product`.

**Claude Tag direct messages.** One-to-one direct messages with Claude Tag are treated differently from channel usage. They are included under the product `claude-tag`, provided the member has connected a Claude account. Direct messages from a member who has not connected one are absent from this report.

**Status of the endpoint.** Get Per-User Cost belongs to the legacy Claude Enterprise usage and cost reports. A team building a new integration should use `GET /v1/organizations/analytics/cost` in the Usage and Cost Analytics API. For teams that already depend on the legacy report, Anthropic provides the guide "Migrate from the Claude Enterprise usage and cost reports."